No second form is needed on Claude Platform for an organization that wants Enterprise Data Controls and also wants an exemption from the data retention that Covered Models require. Whether the exemption is part of the request hinges on Legacy zero data retention (Legacy ZDR): an organization that has it already is covered, and one that lacks it is not. Both items are bundled into the application for Enterprise Frontier Safeguards (EFS), a program in beta.